After a call where most people nodded along to a recommendation, Leila asked whether her team could treat the outcome as settled for the Model Context Protocol (MCP). The answer depends on which type of group held the call.

An MCP interest group decides by rough consensus, and its decisions are non-binding. If the call belonged to an interest group, such as Security, the result is a recommendation. An MCP working group, such as Transports, makes decisions that are binding within its scope. It gets there in ordered steps: lazy consensus first, then a vote, then escalation. Under lazy consensus a proposal is announced with a deadline, silence counts as consent, and it is accepted if no WG Member blocks it. Leila should check the group type, and for a working group, whether the matter falls inside its scope.